**We're replacing manual ticket assignment with Claude anyway, so why spend time documenting a process that's going away?**

Because the more you know about how humans handle certain cases, the better you can work with Claude on the task. Investigating the current routing process comes first, before you automate anything. Questions worth answering include:

* Which criteria determine the SLA (service level agreement) or service offering that applies?
* Does routing decide which support tier or product specialist receives a ticket?
* Are automated rules or workflows already in place, and in what cases do they fail?
* What happens to edge cases or ambiguous tickets?
* How does the team prioritize tickets?

After that investigation, the next step is defining the user intent categories that Claude will classify tickets into.